"If I ask it to update a deal after a meeting, does it just change the record?" A newly hired seller at a staffing agency put this question to his team lead. He was nervous about a wrong detail landing in the system under his name.

With Salesforce in Claude, the plugin built with Salesforce and available in beta as of September 15, 2026, the change is not written straight away under the default behavior. CRM updates, meaning changes to customer records in Salesforce, are among the work its 37 skills cover. By default, Claude asks the seller to approve each change before it is written. The new hire would therefore be asked about each update first and could check it before agreeing.